After a session of launching, grading and adjusting an agent, the technical co-founder of a recruiting startup wants one place that shows how things ended up, without scrolling back through the terminal. The `launch-your-agent` skill, which helps founders build on Claude Managed Agents from inside Claude Code, uses its overview page for this. According to the CLAUDE.md in the anthropics/launch-your-agent repository, the overview page is the closing interface. At the end of the flow it is reopened in the browser, showing the run log, the verdicts, the schedule and links to the Console. It is the same HTML file that was written once earlier and edited in place as the build changed, so the co-founder is looking at the page in its final, updated state.